Irrelevant context piling up, earlier work interfering with new analysis, and retyping the same prompts are three problems in Claude Code sessions that Anthropic addresses with tips beyond CLAUDE.md configuration. The matching techniques are the `/clear` command to reset the context window, subagents for distinct phases of work, and custom slash commands. Anthropic lists them as additional tips in its CLAUDE.md guide, published November 25, 2025.